According to its Claude marketplace listing, the Google Slides plugin suits four kinds of work. One is converting notes into slides within a deck that already exists. Another is refreshing a presentation that has gone out of date. The listing also names tightening a deck's narrative ahead of a meeting and reviewing slides that another person has shared with the user.